**Our Claude prompt has grown into one blob: rules, background, samples, and whatever the user pasted in. What's the recommended way to keep those parts straight?**

Separate them with XML tags. Tags help Claude parse a complex prompt without ambiguity, and they are especially useful in your situation, where instructions, context, examples, and variable inputs are mixed together. Giving each type of content its own tag reduces misinterpretation. Names such as `<instructions>`, `<context>`, and `<input>` work as examples:

```xml
<instructions>Summarize the input in three sentences.</instructions>
<context>The summary is for a weekly engineering newsletter.</context>
<input>{{USER_TEXT}}</input>
```

In this template, `{{USER_TEXT}}` is a placeholder that you replace with the pasted content. The approach applies to current Claude models, including Claude 4.6 and later models and Claude Haiku 4.5.